A refused Admin API request during Google Cloud Storage setup for customer-owned storage (Enterprise Frontier Safeguards on Claude Platform, beta) makes the SDK call fail with an error. Seven Anthropic SDKs, those for Python, TypeScript, C#, Go, Java, PHP and Ruby, put the complete response body in that error's text, whereas Rust code calls `error_code()` on the API error. With any of the seven, read the text and locate `error.details.error_code`.